Last month, a podcast network's platform engineer generated a server certificate by hand, reusing a template from another project. It hasn't expired, but Claude can't complete a single call to the episode scheduling tool.

The tool sits behind an MCP tunnel in Claude Enterprise, and the tunnel's proxy logs `tls handshake failed` on every request. Repetition of that kind means that Anthropic rejects the certificate that the proxy uses; only a single line during a reconnect is expected. An unexpired certificate can still miss one of the tunnel's certificate requirements.

The engineer checks the server certificate, then renews it with one that passes. The other causes deserve a look too: a certificate authority that isn't active on the tunnel, an underscore in the route name, and expiry. Research preview tunnels must be on release 3.0.0 or later for these instructions.